Flip, retry, fail: a developer at a candle-making shop, whose product-description writer uses Claude Platform on AWS, watched a colleague enable activity reporting and reran his script within seconds. It returned the same 400 error, `Compliance API is not enabled for this organization`, and he started looking for a second switch.

The control for this is the **Compliance API** toggle on the Compliance page of the Claude Console, at platform.claude.com/data-controls/compliance. The IAM principal that uses it needs the `aws-external-anthropic:UpdateComplianceSettings` action on `Resource: "*"`, which the `AnthropicFullAccess` policy includes.

After the toggle is on, he should wait about 1 minute before sending the Activity Feed request, `GET /v1/compliance/activities`, again. A list in the response, even an empty one, confirms that the Compliance API is on. He can then read `anthropic_access` events, the Access Transparency records of someone at Anthropic viewing his data.